**Which MCP client and server pairings work across protocol eras**

The Model Context Protocol (MCP) specification, revision `2026-07-28`, sorts implementations into three eras. A *modern* implementation speaks revision `2026-07-28` or later and sends its version, identity and capabilities as metadata on every request, in the `_meta` field. A *legacy* implementation speaks `2025-11-25` or earlier and opens a session with an `initialize` handshake. A *dual-era* implementation supports both. Three kinds of client and three kinds of server give nine pairings, and seven of them work. The two failures are the pairings in which a modern-only side meets a legacy-only side. Whenever either party is dual-era, the pairing works.

The first failure is a modern client calling a legacy server. The outcome is unpredictable: the server may answer with an error of its own choosing, may send nothing back, or may even accept a method that is ambiguous between the eras and run it under legacy semantics.

The second failure is the reverse, a legacy client calling a modern server. On stdio the client sends `initialize`, which the server does not know as a method, and the request is also missing the required `_meta` fields. The server rejects it with a JSON-RPC error, and the exact code is implementation-defined. The client cannot recover, because legacy clients have no fall-forward mechanism.

At the other end of the range, two dual-era parties have both eras available. On stdio the client probes with `server/discover` and receives a `DiscoverResult` or an `UnsupportedProtocolVersionError`. On HTTP its first modern request either succeeds or draws a modern error. Provided that both sides support a common modern version, the client remains modern.